**Fully supported pipelines in the nextflow-development skill**

The nextflow-development skill in Anthropic's bio-research plugin auto-detects an appropriate nf-core pipeline from a study's library strategy, meaning its sequencing data type such as RNA-Seq. Three pipelines have full support, which covers configs, samplesheet generation and documentation: nf-core/rnaseq for RNA-Seq, nf-core/atacseq for ATAC-seq, and nf-core/sarek for WGS/WXS. The skill's GEO/SRA acquisition guide marks these three with a star (★) in its table of supported pipelines.